"Very salesy" is how Jon Noronha described the tone of the language model that his company first used to generate presentations. He said users had been frustrated because the presentations all sounded alike in tone. The model tested as a replacement wrote in a more neutral tone and could adapt to different audiences, qualities that users appreciated, according to Anthropic's customer story. The company was Gamma, which Noronha co-founded, and the model under test was Claude 3 Haiku.